**Will I get an approval prompt before the agent hits an external site?**

*Managed Agents, cloud sandbox, unrestricted network, default tool settings. Does anything stop and ask first?*

Nothing does. A permission policy decides whether a tool call needs approval, and in Claude Managed Agents (beta) the agent toolset defaults to `always_allow`. With that policy, `bash` commands execute with no approval step. Combined with `unrestricted` networking, this means a command that posts data or calls an outside API goes out without any pause.

If you keep `unrestricted` networking, consider changing the `bash` tool's permission policy from the default to `always_ask` or `auto`. The other lever is the network: `limited` networking with an explicit `allowed_hosts` list narrows where those commands can connect.